**Q: SuperMe plugin: which skills are included?**

The SuperMe listing in the Claude marketplace shows six skills under "What's included", each with a note on when it should be used:

- `ask-how-others-handle-this`, for questions about what to do or how others have handled something in business, work or career
- `choose-what-to-build`, for prioritizing features or a roadmap
- `evaluate-metrics`, for judging whether a number or test result is good or real
- `fundraise`, for whether, when or how to raise money
- `get-customers`, for getting customers, launching or growing
- `hire-someone`, for hiring

According to the listing, SuperMe brings perspectives from top operator profiles across product, growth and marketing.